A customer issuer is the Anthropic URL that identifies an organization running agents in Claude Managed Agents. To accept that organization's workload authorization grants (short-lived agent JWTs, in beta), you establish trust once per customer. Get the issuer URL through a channel where you can confirm the customer's identity, check that it starts with `https://identity.anthropic.com/issuers/`, and store the full URL with the customer's account or accounts.